**Why does a 9:00 cron schedule list runs at 16:00?**

*The Managed Agents deployment example uses `0 9 * * 1-5`, but the upcoming runs say 16:00. Did the API drop the time zone?*

The time zone is kept. The Create Deployment response (Claude API, Managed Agents beta) repeats your `expression`, `timezone` and `type`, then adds two computed fields, `last_run_at` and `upcoming_runs_at`. In Anthropic's example those timestamps are written in UTC, marked by the trailing `Z`:

```json
"schedule": {
  "expression": "0 9 * * 1-5",
  "timezone": "America/Los_Angeles",
  "type": "cron",
  "last_run_at": "2026-03-16T16:00:09Z",
  "upcoming_runs_at": ["2026-03-17T16:00:00Z", "2026-03-18T16:00:00Z"]
}
```

Those 16:00 UTC entries are the 9:00 runs in `America/Los_Angeles` on those dates. `upcoming_runs_at` holds up to 5 timestamps, and manual runs do not update `last_run_at`.